An IT automation consultant already wrote scripts that list people and send invitations for one client's Claude Console organization. A second client, a publishing house, uses Claude Enterprise (claude.ai), and he is searching for a separate interface to do the same job there.

There is no separate interface. Claude Enterprise user management is part of the Admin API, a single set of endpoints under `https://api.anthropic.com/v1/organizations/`. The member and invite endpoints are the same ones that Claude Console organizations call.

Some things do differ. The two organization types authenticate with different Admin API keys, so the publishing house needs an Enterprise Admin API key with matching scopes, such as `read:members` and `write:members`. The group and custom-role endpoints belong to the same API but exist only for Claude Enterprise, so he can use them for the publisher and not for the Claude Console client.